**Help desk guide: reading restriction messages in a Claude Enterprise organization**

When a member reports that something in Claude is missing or locked, ask for the exact wording on their screen. Custom roles, which apply to members whose role is "Custom," restrict both capabilities (built-in features such as chat or web search) and connectors (added services such as Slack), and the two produce different signs.

**Capability restrictions name their cause.**

- "This feature is disabled for your organization." The feature is greyed out or hidden because it's off at the organization level. Editing a custom role won't help.
- "Contact your admin to request access to this feature." The feature is greyed out or hidden because none of the member's roles grants it.
- The member signs in and arrives at their settings page with no products to use. Their roles grant no product access at all.

**Connector restrictions don't name their cause.**

- A connector is absent from the connector menu. It's blocked for the member's role.
- "This tool is not enabled for your role. Contact your administrator." The connector is visible, but this tool is blocked and grayed out in connector settings.
- A lock icon appears on a working tool. It's capped at "Always ask," so the personal menu holds only "Needs approval" and "Blocked," and Claude requests confirmation ahead of each call in chats and in tasks the member starts.

Although the blocked-tool message mentions a role, it doesn't prove that a role is responsible. Members get identical wording when the organization-wide tool policy imposes the limit, when a role grant does, and when both do. An administrator locates the cause by setting the policy from Organization settings > Connectors beside the member's role grants.